**Runbook: correcting OneLogin mappings for Claude and confirming the result**

*Scope: Claude Enterprise plans and Console organizations that provision seats through OneLogin SCIM, where the SCIM email and the SAML SSO email have been found to differ.*

**Change both mappings**

- In Applications → [Claude app] → Parameters, find the row for the email attribute Claude receives and set its Value to Email.
- In the SSO tab (or in Parameters, for SAML attributes), point the email attribute at that same Email field.
- Click "Save."

Each mapping needs its own edit. Updating the SAML attributes does nothing to the SCIM parameters.

**Force a full re-sync**

An incremental sync leaves existing records untouched after a mapping change, so the provisioning cycle has to restart in full. In the app's Provisioning tab, run the Re-sync or Sync All option. For a single person, go to Users → [User] → Applications, find the Claude app and choose Re-provision. If the re-sync does not appear to start, try removing the affected people from the app and assigning them again.

**Check before announcing**

Open the OneLogin provisioning activity log and look for errors. Confirm that the updated email values appear there, and for a sample of people confirm that the logged email has the same format SSO sends. Ask people to retry only after these checks pass.

**Test with a real person**

Have one affected person clear browser cookies for claude.ai and then log in via SSO. Anyone whose Claude Code authentication was failing runs this command again and confirms that the email matches their provisioned seat:

```bash
claude auth login --enterprise
```